**Five mistaken beliefs about outcomes in Claude Managed Agents**

In Claude Managed Agents (beta), an outcome is a statement of what "done" looks like: a task description and a rubric that a separate grader checks. These five assumptions often lead developers astray.

*"I pass the outcome as an argument to `sessions.create()`."* No such field exists. An outcome is an event of type `user.define_outcome`. Send it after creation through `client.beta.sessions.events.send(session_id=session.id, events=[...])`, or make it a single entry in the `initial_events` array of the create call. The second route saves a round trip and follows identical rules.

*"The agent waits until I say go."* Work begins when the event is received, since its `description` is the task. Do not follow it with a `user.message` kickoff. A message is warranted only when the outcome's wording is too general to carry the input, as with "fixes the reported bug". The message then goes first and the outcome second, in one `initial_events` array.

*"Outcomes need their own beta header."* The SDK attaches `managed-agents-2026-04-01` to each `client.beta.sessions.*` call automatically, and that header is sufficient.

*"High stakes justify grading every answer."* An agent that handles Q&A, support or solver traffic opens with plain `user.message`. It gets no per-answer outcome, no checker agents and no re-check loop in the client, regardless of how much accuracy matters. The test is whether the request turns into a deliverable of its own. One PR per issue does, and its session gets an outcome. A reply or short answer does not.

*"Emailing the result makes it a messaging job."* A session or scheduled run that builds a report, dataset or PR still starts with `user.define_outcome`, even when its last step emails or posts that artifact.